No public cloud is involved at a municipal water utility. Its pump-monitoring agents use a self-hosted Claude Managed Agents server, and the team already runs HashiCorp's secrets server on site, with a certificate signed in-house. The developer wants the agents' stored credentials kept there.

Set `secret_store.type: hashicorp_vault`. This type requires `secret_store.address`, the Vault server's `https://` URL, and exactly one login method: `token_file`, `kubernetes`, or `approle`. The required `prefix` ends with `/`.

Three optional settings adapt it to the site. `secret_store.ca_cert_file` is a PEM file with the certificate authority that signed Vault's certificate. `secret_store.mount` is the path of the KV version 2 secrets engine, `secret` by default. `secret_store.namespace` is the Vault Enterprise namespace that holds the mount and the login method.

```yaml
secret_store:
  type: hashicorp_vault
  prefix: pump-agents/
  address: https://vault.example.internal
  mount: operations
  ca_cert_file: /etc/cma/vault-ca.pem
  token_file: /run/vault/token
```